Plant sightings sent to a hiking-trail survey app come back from Claude as tidy records. The developer described the record as a Python class in most places and as a hand-written dictionary in one. Now that the `anthropic` Python SDK is going from 0.x to 1.x, she fears rewriting all of them.

Both styles use the argument `output_format`, so one search finds them:

```bash
rg -n -F "output_format"
```

The value after the equals sign tells the two apart. Passing a model class to the SDK's helpers, written `output_format=Model`, works the same in 1.x as in 0.x, so those calls stay as they are. The hits that the upgrade concerns are raw dicts, written `output_format={...}`.

For this app, the class-based calls come off the checklist and the single dictionary-based call remains on it for editing.